**From a route called `docs` to a usable address**

Take an MCP server that answers at `/mcp` and has the route name `docs` on a Claude Enterprise MCP tunnel. The tunnel's page in claude.ai shows the domain `abc123.tunnel.anthropic.com`. Putting the route in front of the domain and the path after it gives `https://docs.abc123.tunnel.anthropic.com/mcp`. This is the connector URL for that server's custom connector. A second server behind the same tunnel gets one custom connector of its own, with a URL built the same way.